Diego, a freelance web developer, heard from a friend that Claude Code's desktop alerts now quote the beginning of Claude's reply. He finds wordy pop-ups distracting and went looking for a switch in `/config`, where he found none.

Conversation previews in Claude Code's terminal desktop notifications are rolling out gradually. The **Show previews in local notifications** row shows up in `/config` when the rollout reaches him, which explains the missing switch. The key behind the row is `showNotificationPreviews`, which requires Claude Code v2.1.348 or later and defaults to `true`.

To turn previews off, Diego sets the key in `~/.claude.json`, not in `settings.json`, where Claude Code ignores it:

```json
{
  "showNotificationPreviews": false
}
```

With `false`, a notification carries a generic message such as `Claude is waiting for your input`.